**Q: Setting up a redesigned Claude project: what do I pick, and what can I configure?**

At the start, you select a goal along with the repo or context that the project will work from. Claude begins by suggesting work it can pick up right away. Five things are configurable for a redesigned Claude project: its cloud environment, connectors, plugins, instructions and model. This setup applies to the redesigned projects that Anthropic released in beta in Claude Code on September 17, 2026.